After a new AI rule is issued, a governance team needs to see which gaps it opens and what remediation it forces. Answering that means comparing the regulation with the team's existing posture. In the ai-governance-legal plugin, part of Anthropic's anthropics/claude-for-legal repository, that diff between a new AI regulation and the team's posture is run with this command:

```
/ai-governance-legal:reg-gap-analysis
```